# Pre-Deployment Checklist for Forking the Long-Horizon Coding Agent Demo

These checks come from LEARNINGS.md in anthropics/riv2025-long-horizon-coding-agent-demo, an archived demo in which an agent on AWS Bedrock AgentCore builds applications from GitHub issues. Names in angle brackets are placeholders.

- **Is the Docker image ARM64?** AgentCore runs on Graviton. Omitting the platform flag yields an amd64 image that never starts and reports nothing to GitHub or CloudWatch. Always build this way, where `<ECR_URI>` comes from `make show-config`:

  ```bash
  docker build --platform linux/arm64 -t <ECR_URI>:latest .
  ```

- **Can you push to the target repository?** Some corporate environments run git hooks, such as a code-scanner hook, that stop `git push` to repos not on an allowlist. The documented workaround uploads workflow files directly through the GitHub Contents API with `gh api` and `-X PUT`.

- **Does the GitHub Actions IAM user hold both STS permissions?** Using `role-to-assume` in `aws-actions/configure-aws-credentials@v4` needs `sts:TagSession` as well as `sts:AssumeRole`. The recorded deployment had only the latter, and adding `sts:TagSession` to the user's policy was the fix.

- **Is the session long enough?** A typical full-stack build takes 2–6 hours, yet the Makefile default `SESSION_DURATION_HOURS ?= 1.0` allowed 1 hour. Change it to `SESSION_DURATION_HOURS ?= 7.0`, matching the `7.0` that the Python code uses when the variable is absent.

- **Is a stray region exported in your shell?** A wrong exported `AWS_REGION` gets baked into the runtime. Either run `make update-runtime-env AWS_REGION=<REGION>` or run `unset AWS_REGION` first so the Makefile's `?=` default applies. The root fix still needed is `"AWS_REGION": "$(CF_REGION)"` in the Makefile's runtime env var block, since `CF_REGION` is a non-exported internal variable.